Webhook events stop arriving once an MCP client quits renewing its subscription: the subscription lapses, and the server frees the resources it held. Renewal means repeating `events/subscribe` ahead of the deadline, and only a subscription granted no expiry is exempt. SEP-3415, the Final Events extension proposal of 2026-10-05 for Model Context Protocol revision `2026-07-28` onward, has that deadline negotiated at subscribe time, with the client suggesting and the server granting. The granted lifetime is the subscription's TTL.